To end a `subscriptions/listen` stream over stdio, a Model Context Protocol (MCP) server on version 2026-07-28 sends a notification that carries the ID of the `subscriptions/listen` request which opened that stream. The method is `notifications/cancelled` (schema type `CancelledNotification`), the same one clients use to cancel requests they issued. Terminating such a stream is the only purpose permitted on the server side: a server MUST NOT cancel any other request with it.